**What Claude does with a request, and why prompt caching exists**

A message sent to Claude, for example through Amazon Bedrock, is not answered immediately. Claude works through four steps in order:

1. It tokenizes the prompt, breaking the input into tokens.
2. It creates an embedding for each token.
3. It adds context based on the surrounding text.
4. It generates the output text.

Only the last step produces the reply. The first three are preprocessing: they operate on the input message alone, and all of them take place before Claude generates any part of its response. For a request that begins "Summarize this long text:" and continues with a long document, the tokenizing, embedding and context-building are finished before the summary is written.

What happens to that preprocessing afterward depends on whether prompt caching is in use. In an ordinary request without caching, Claude finishes processing, sends back its response, and then throws away all the computational work it just did. None of it is available to the next request.

Prompt caching is the feature that changes this. It reuses computational work from previous requests, which has two effects: Claude's responses arrive faster, and text generation costs less. The work being reused is the preprocessing from steps one to three, which would otherwise be discarded as soon as the response was sent.